**Where does the code for Anthropic's Python client live? I'd like to read it myself.**

It's on GitHub, in the repository `anthropics/anthropic-sdk-python`: https://github.com/anthropics/anthropic-sdk-python. That repository hosts the Anthropic Python SDK, the library you install with `pip install anthropic` to call the Claude API from Python. It also contains the v1 migration guide, which lists the breaking changes for anyone upgrading from a 0.x release. Keep one caution in mind while browsing. Some internals you'll find are technically public but not intended or documented for external use, and the SDK may change those in backward-incompatible ways in a minor release, so avoid building on them.